**Q: Half my team is on-call or out at some point this sprint. How does the /sprint-planning plan show who has room and whether we're overloaded?**

The `/sprint-planning` skill in Anthropic's product-management plugin (anthropics/knowledge-work-plugins) has a capacity table with one row per person. Each row gives available days, an allocation in points or hours, and notes such as PTO (paid time off) or on-call duty, followed by a total row:

```markdown
| Person | Available Days | Allocation | Notes |
|---|---|---|---|
| [Name] | [X] of [Y] | [X] points/hours | [PTO, on-call, etc.] |
| **Total** | **[X]** | **[X] points** | |
```

The plan also states planned capacity in points next to sprint load in points, with the load expressed as a percentage of capacity:

```markdown
### Planned Capacity: [X] points | Sprint Load: [X] points ([X]% of capacity)
```